**Q: We already run a backend and want every Claude call from our Swift app to pass through it. How do we set that up with Claude for Foundation Models?**

Use `.proxied` auth together with `baseURL`. Claude for Foundation Models (a beta package targeting the OS 27 betas) then sends requests to your relay, the server at `baseURL`, and the relay adds the credential server-side. The app itself ships no key.

```swift
ClaudeLanguageModel(
  name: .sonnet5,
  auth: .proxied(headers: ["X-App-Token": "..."]),
  baseURL: URL(string: "https://api.yourapp.com/claude")!
)
```

The `headers` dictionary goes out on every request, which gives your proxy a way to authorize the caller. In this example the proxy would check `X-App-Token`. If your proxy needs no headers, pass an empty dictionary with `.proxied(headers: [:])`.